The deployment directory is where Docker Compose commands run when you remove one install of a Claude Enterprise MCP tunnel, meaning the tunnel stack on one cluster or host. Helm commands instead assume `values.yaml` and the name `mcp-tunnel`. Both defaults hold unless a step says otherwise. For an install that has another install name, put that name wherever `mcp-tunnel` appears in its steps and commands, including those on linked documentation pages.